**I assumed zero data retention covers Claude Managed Agents the way it would any Claude API call, so transcripts vanish when a session ends. Is that right?**

That assumption is wrong on both counts. Claude Managed Agents (beta) is not eligible for zero data retention (ZDR). A single exception exists: self-hosted Managed Agents under Legacy ZDR.

On transcripts, a Managed Agents session is a stateful resource. Its transcript doesn't go away because the agent finished working; it persists until you delete it. If you want a transcript gone, deleting it is a step you take yourself.